Filtering by project is the wrong way to find the chats at risk when a Claude Enterprise organization removes a project in claude.ai's new projects experience (`is_coordinated: true`). An affected chat might belong to some other project or stand outside all projects, and the Compliance API's Delete project response won't identify it. The export therefore goes by person: gather the chats of the project's owner ahead of the delete. List chats does this when it receives the owner's ID in `user_ids[]` and no `project_ids[]` value:

```
GET /v1/compliance/apps/chats?user_ids[]={user_id}
```